Priya maintains a chatbot that answers questions from her company's help articles. After every change, she rereads a hundred answers by hand to see whether quality slipped.

The Claude Cookbook guide "Retrieval augmented generation" (published July 2, 2024) replaces that chore with an end-to-end evaluation. A judge model compares each Generated Answer, which the pipeline produces, with a Correct Answer from the evaluation set. In the recorded run, Claude 3 Haiku generated the answers and Claude 3.5 Sonnet judged them. The judge returns its verdict as XML:

```xml
<content>
<explanation>The Generated Answer is correct. ...</explanation>
<is_correct>true</is_correct>
</content>
```

The `<content>` element holds an `<explanation>` of the reasoning and an `<is_correct>` value of `true` or `false`. Priya can count the `true` values for accuracy and read the explanations of the failures. The guide warns that a full run takes a while and may hit rate limits, depending on usage tier.